The `/v1/compliance/transparency_log/inclusion` endpoint of the Compliance API returns an inclusion proof for one event in the Access Transparency transparency log (beta). This curl command requests the proof for the event at position 41, passing `leaf_index` as a query parameter and sending the `x-api-key` and `anthropic-version: 2026-10-21` headers:

```bash
curl --fail-with-body -sS -G \
  "https://api.anthropic.com/v1/compliance/transparency_log/inclusion" \
  --data-urlencode "leaf_index=41" \
  -H "x-api-key: $ANTHROPIC_COMPLIANCE_ACCESS_KEY" \
  -H "anthropic-version: 2026-10-21"
```